**Filtering scan events in an OpenTelemetry collector**

*Q: Claude Desktop 3P, skill scanning on, collector receiving data. What do I filter on to find scan events?*

Filter on the log record body. Claude Desktop on third-party (3P) delivers scan results to your OpenTelemetry collector as log records, and the body tells you what was scanned:

```
custom3p_skill_scan_completed
custom3p_plugin_scan_completed
```

The first value marks a completed scan of a skill. The second marks a completed scan of a plugin and is sent by Claude Desktop 20.10192.0 or later, which is also the version from which uploaded plugins are scanned. These records arrive only if `otlpEndpoint` is set and `otlpDesktopLogLevel` isn't `off`.